Storing a copy in your own bucket doesn't on its own let your team read it. With access to Enterprise Frontier Safeguards (beta, Claude Platform), workspaces set to retain data may hold copies of API requests and responses in that bucket or in Anthropic-managed storage, and a later change to workspace or organization settings won't remove them. Two conditions open a copy to your team, and either is enough. Anthropic can flag it for your review, or you can connect **Safety Case and Transcript storage**.